**Q: I assumed the longer my nightly reviewer keeps resuming the same session, the better it gets. Is there any reason to ever wipe it? It's the Cookbook's `scheduled_review.py`.**

There are two. A long-lived resumed session in the Claude Agent SDK gathers context by design, and that context grows cost and can anchor the reviewer on old conclusions. The Claude Cookbook recipe (Python) therefore calls for a regular reset, weekly or whenever the repository changes shape. To reset, delete `.last_review_session`, the session file that the script keeps beside itself in its service directory. The next run then reviews cold, meaning with no prior session loaded, and rebuilds the baseline that later runs resume from.